Shelf photos from a supermarket aisle hold dozens of tiny price tags, and a retail-audit app asks Claude Opus 4.6 to read them. The developer has been cutting each photo into fixed squares in advance, which slices some tags in half.

Giving Claude a crop tool, or an agent skill that serves the same purpose, lets it "zoom" in on the regions of the image that matter. Claude Opus 4.5 and Claude Opus 4.6 already have better vision than previous Claude models, and this technique has proven effective at boosting performance further. Testing has shown consistent uplift on image evaluations when Claude is able to zoom in on relevant regions.

The developer can send the whole shelf photo and offer the crop tool alongside it. Anthropic's recipe for building the tool is at https://platform.claude.com/cookbook/multimodal-crop-tool.